**Calling a project `.ps1` script from a hook**

To run a script such as `check.ps1` from a project's `.claude\hooks` folder, a Claude Code hook on Windows set to `"shell": "powershell"` needs the project root in its shell-form command. Put the path in double quotes: single quotes stop PowerShell from expanding variables, so a path placeholder inside them does not work. Two spellings supply the root, `${CLAUDE_PROJECT_DIR}` and `$env:CLAUDE_PROJECT_DIR`, and this `command` value uses the second:

```json
"command": "& \"$env:CLAUDE_PROJECT_DIR\\.claude\\hooks\\check.ps1\""
```